An old Linux box at a community radio station is about to host a playlist scheduling agent. The volunteer developer writes TypeScript, and the machine has Node.js 20 and no `unzip`.

Two things need fixing before it can run a TypeScript SDK worker for self-hosted Claude Managed Agents (beta). A worker is the process that claims sessions and runs their tools on your host. The TypeScript one requires Node.js 22 or later, plus `unzip` and `tar` on the `PATH`. A quick check covers all three:

```bash
node --version
command -v unzip tar
```

The alternative is another language. The Python and Go SDK workers need no additional binaries, because they extract archives with their standard libraries. Every worker, in any language, still needs `/bin/bash` at that exact path. Attaching memory stores to the agent's sessions would add further host requirements.